**Worked example: reading four computer use updates**

An administrator pulls activities from the Compliance API (`GET /v1/compliance/activities`) and collects these entries from the `updates` arrays of several `ClaudeOrganizationSettingsUpdated` activities:

```json
[
  {"type": "claude_computer_use_enabled", "current_value": true, "previous_value": false},
  {"type": "claude_computer_use_denied_apps_changed", "current_value": 5, "previous_value": 0},
  {"type": "claude_computer_use_allowed_apps_changed", "current_value": 3, "previous_value": null},
  {"type": "claude_computer_use_app_list_mode", "current_value": "allowed_apps", "previous_value": "denied_apps"}
]
```

**Entry 1** records a change to the organization's "Computer use" setting. That setting governs whether members whose role allows it may let Claude see their own computer's screen and work its mouse and keyboard. For this type, `current_value` is a boolean that is always set.

**Entry 2** concerns the denied apps list, which, while in use, names the apps on members' computers that Claude cannot ask to use. The earlier 0 means the organization had no list, and it now holds five app IDs. A `current_value` of 0 would mean the list was cleared, and a null `previous_value` would mean the stored list could not be read.

**Entry 3** concerns the allowed apps list, which, while in use, names the only apps Claude can ask to use. It now has three app IDs. The null before it is ambiguous, because either no list had been saved or the stored one could not be read. A `current_value` of 0 would mean the list allows no app.

**Entry 4** switches which list applies, from denied to allowed. Changing the mode keeps both lists. The third possible value is `"unspecified"`.

Five IDs need not mean five apps, since one app can have several IDs. Entries 2 and 3 give only the count, never the IDs or what was added or removed, so an edit can leave the number unchanged.